One read gives an auditor the ranges, the list's version and the allowlist's state in a single object:

```json
{
  "type": "ip_allowlist",
  "ip_ranges": ["198.51.100.0/24", "203.0.113.0/24"],
  "ip_ranges_version": "09b7842f4c2732d8848f1d4c2fa72b037903aaa8568c48d3db55a3c7bed395a8",
  "enforcement": {
    "type": "enabled",
    "admin_access": { "type": "any_address" }
  }
}
```

The version string identifies this particular list, and `enforcement` describes whether the allowlist is on. The Claude Admin API (beta) returns this shape from `GET /v1/organizations/ip_allowlist`, which the Python SDK exposes as `client.beta.organization.ip_allowlist.retrieve()`.